**When a shorter description stops a skill from firing**

A skill in a Claude Code plugin may stop triggering after its author trims the description to save tokens in every session. The description does two things at once: it counts toward the plugin's always-on token cost, and it is the text Claude compares a request with. So each round of trimming should be followed by a triggering check, done in the plugin's eval suite with a `tool_used: Skill` grader.